**Checklist: keeping custom skills when you move to a Claude Team or Enterprise organization**

Custom skills are the ones you created or uploaded to teach Claude your workflows. They don't move when you migrate a personal Claude account to a Team or Enterprise organization, so save them beforehand.

**Before migrating**

- [ ] Go to Customize > Skills and decide which custom skills to keep.
- [ ] For each one, click the skill to view its details, click the "..." button next to the toggle, and select "Download."

**After migrating**

- [ ] Upload each skill in Customize > Skills as a ZIP file containing the skill folder.
- [ ] If an upload fails, check the common causes: the ZIP is over the size limits, the folder name differs from the skill name, the required skill.md file is absent, or the name or description has invalid characters.

**If you upload a skill you didn't mean to keep**

- [ ] Open it in Customize > Skills and disable it with the toggle in the upper right corner.
- [ ] Click "..." next to the toggle, choose "Delete," and confirm with "Delete."
- [ ] Hold on to the file, since re-uploading it adds the skill again.

**If you plan to share with a group (Enterprise plans only)**

- [ ] Look for the group when you choose who to share with.
- [ ] If it is missing, contact an organization owner, who needs to turn on that group's "Share resources with this group" visibility setting.